**I was about to write my own pagination loop for a Claude Managed Agents session's event history. Does the Ruby gem already handle that?**

Yes. List the session's events and chain `auto_paging_each`, which moves through the pages automatically and yields one event at a time:

```ruby
client.beta.sessions.events.list(session.id).auto_paging_each do |event|
  puts "#{event.type}: #{event.id}"
end
```

The session ID is the positional argument to `client.beta.sessions.events.list`. Each event exposes `event.type` and `event.id`, enough for a one-line log entry. If you branch on the type, remember that it is a Symbol: compare with `:"agent.message"`, not the string `"agent.message"`. This is the polling approach; live streaming uses `client.beta.sessions.events.stream_events(session.id)` instead.